**Tunnel OAuth configuration** lets a Claude Enterprise connector for a tunneled MCP server carry its own OAuth URLs. It depends on one earlier step: the authorization server (your identity provider) must already have a route through the MCP tunnel. With the route in place, gather five values for an Owner: **Issuer**, **Authorization endpoint**, **Token endpoint**, **Registration endpoint (optional)** and **Requested scopes**. Take each endpoint's path from the authorization server's metadata and leave it as written, so a path of `/oauth/token` stays `/oauth/token`.